A firmware group's builds depend on a cross-compiler, a company command-line tool, and a package registry reachable only from the office network. Tomasz, their build engineer, wants tasks started from claude.ai to compile and test the code, and a colleague suggested opening the registry to the internet.

Claude Code self-hosted environments, in public beta on Team and Enterprise plans and off by default, remove that need. Cloud sessions sent to such an environment are executed by runners, programs on hosts inside the organization's own network. From there a session can reach internal services, databases, and registries without any of them being exposed to the public internet.

For the toolchain, Tomasz pre-installs the compilers, SDKs, and internal CLIs in the runner image, so every session starts ready to build. His team maintains that image and operates the runners.